An associate at a private equity firm has been asked to build a list of companies the fund might acquire and to prepare first messages to their founders. She wonders whether Anthropic's financial-services tooling has a shortcut for that early stage of the work.

It does. Anthropic's GitHub repository anthropics/financial-services includes a private-equity vertical plugin, which is a bundle of skills, slash commands and data connectors for that line of work. One of its slash commands is `/source`, defined in `plugins/vertical-plugins/private-equity/commands/source.md`. Its description reads: "Source deals — discover companies and draft founder outreach". That covers both halves of her assignment, finding the companies and writing to the founders.

The repository states that its agents draft work product for review by a qualified professional and that every output is staged for human sign-off, so she still reviews the results herself.